Priya maintains build pipelines at a logistics firm and wants to send a fix to the GitHub Action her team uses to run Claude Code in workflows. Before she blocks out an afternoon, she needs to know what her laptop must have.

The contributing guide for Claude Code Base Action, the file `base-action/CONTRIBUTING.md` in the `anthropics/claude-code-action` GitHub repository, lists four prerequisites:

- the Bun runtime
- Docker, which is used for running GitHub Actions locally
- act, the tool from `nektos/act`, which the project's test script installs automatically
- an Anthropic API key, needed for testing

In practice Priya has to arrange three of these herself: Bun, Docker and the API key. The fourth, act, arrives through the test script `./test-local.sh` when it is missing, though on macOS that installation requires Homebrew.